**"Plan-validate-execute" and the four cases that call for it**

"Plan-validate-execute" is how an Agent Skill creates verifiable intermediate outputs. Claude first writes a plan file in a structured format, a script validates that plan, and only then does Claude execute it. The pattern is meant for four kinds of work:

* batch operations
* destructive changes
* complex validation rules
* high-stakes operations

Its effect is that errors surface before any change is applied.